A computational chemist moving into protein work wants to add a binder design-and-check workflow to her coding assistant and be sure that it loaded properly.

The `binder-gauntlet` skill comes from Anthropic's `anthropics/life-sciences` marketplace. In Claude Code she adds the marketplace and then installs the plugin:

```
/plugin marketplace add anthropics/life-sciences
/plugin install binder-gauntlet@life-sciences
```

Two checks follow. She asks "which skills do you have?" and confirms that the list includes `binder-gauntlet`. Then she runs the skill's self-test once. The command points to a copy of the repository at `~/life-sciences`, which is where the Binder Gauntlet quickstart clones it:

```bash
python3 ~/life-sciences/binder-gauntlet/scripts/sequence_profile.py --self-test
```

These steps cover the plugin and skill only. The design and prediction tools are installed separately, before the session starts.